**Amazon S3 bucket details from an EFS customer**

Amazon S3 buckets that a customer holds for Enterprise Frontier Safeguards (EFS) on Claude Platform are described by three values, all supplied by the customer: a new bucket name, the bucket's region, and the customer's AWS account ID. The region shouldn't be picked blind. Send the customer the list of supported AWS regions first, along with the check for an AWS organization policy that blocks Anthropic.